**Copy test link** is an item in the menu of a connector's row, found under **Connectors** on the OAuth app's **Settings** tab in the Claude Console. It gives you a link to the connector's claude.ai test page for sign-up from your connector (Signing in with Claude beta), which you then open as a different Claude account. The same row also has **Test sign-in**, which is the choice when you test as the account that you use in the Console.